**Q: I'm an admin and I enabled Claude in Slack, but it refuses every request. Our smart reports are gone too. Did I misconfigure something? We're a Claude Enterprise org with CMEK.**

A settings change won't fix this. In a Claude Enterprise organization that uses a customer-managed encryption key (CMEK), Claude in Slack is off, and Claude declines requests even if an admin turns the product on.

Three other features are off regardless of your organization's settings:

* Claude smart reports, at claude.ai/analytics/insights
* Claude Code contribution metrics from GitHub, which are in beta
* Claude Security, which is in beta

That accounts for both symptoms you describe, and it means contribution metrics and Claude Security will be unavailable as well.